**Base URL for the Zoom Tasks API? And is there a spec I can fetch?**

Requests to the Zoom Tasks API go to the base URL `https://api.zoom.us/v2`. Endpoint paths are relative to it, so listing tasks with `GET /tasks/items` means calling:

```
GET https://api.zoom.us/v2/tasks/items
```

A spec is available as well. The Tasks reference in the partner-built Zoom plugin, part of Anthropic's knowledge-work-plugins repository, names this OpenAPI JSON document as the canonical description of the API:

https://developers.zoom.us/api-hub/tasks/methods/endpoints.json

The plugin's own endpoint inventory for Tasks mirrors that file.